A lawyer at an engineering consultancy wrote a risk review of an AI tool last year, and his colleagues liked its layout. He wants future reviews to look the same without his explaining the format each time.

He can share that earlier review during the cold-start-interview skill, which sets up the ai-governance-legal plugin in Anthropic's claude-for-legal repository. A prior AI impact assessment or AI risk assessment is one of the documents it requests, and even a rough one will do. The skill tells Claude to extract its structure as a template: the section headings, the depth of analysis, the format of risk statements, and what mitigation looks like at this company. That template becomes the default output format for the aia-generation skill, which drafts AI impact assessments. Claude also learns from it what his team flags as high-risk.